An offer to join one of Anthropic's past or future financing rounds by putting money into an intermediary entity is prohibited when that entity is a special purpose vehicle, commonly shortened to SPV. Anthropic does not allow this kind of vehicle to acquire its stock. Its transfer restrictions, which are part of the company's bylaws, make any transfer of Anthropic shares to an SPV void.